The approved vendor list for the Claude Cowork EDR integration determines which endpoint detection and response (EDR) sensor packages Claude Desktop will install in the local Cowork virtual machine. A package is installed only when it is signed with an approved vendor's key. The approved vendors are AIR, CrowdStrike, Evoke Security, Kontext, Neo, Netzilo, Palo Alto Networks, Pluto Security, SentinelOne, Tanium, Upwind, and Zscaler. The integration is in beta for Team and Enterprise plans.